**From a decoded Entra token to a federation rule**

Decoding the Entra-issued v2.0 token of an Azure Kubernetes Service (AKS) pod yields three values that Anthropic checks for Claude API access:

```json
{
  "aud": "<APP_ID>",
  "oid": "9f8e7d6c-1a2b-3c4d-5e6f-...",
  "tid": "<TENANT_ID>"
}
```

Here `aud` is a GUID, the client ID of the app registration created as the Claude API audience. The managed identity's object ID appears in `oid`, and `tid` names the Microsoft Entra tenant. In the Anthropic federation rule, the exact `aud` value becomes `match.audience`, while `oid` and `tid` go under `match.claims`.